**A free, instant round is not a win**

Someone hill-climbing a Claude-powered app to cut cost could see the newest row read `$0.00` and `0.0s` and take it for a spectacular improvement. In the claude-api skill's eval loop, those figures mean that the measurement failed. A look at the result rows may show that `usage` or `latency_s`, the fields behind the two columns, are missing, which is a fault in its own right. Each of these symptoms has the same name in `/claude-api hillclimb`: a runner bug.